Lena administers an internal Model Context Protocol (MCP) server that publishes agent skills alongside an unrelated tree of product manuals. She would like to make only the popular skill folders browsable, and she also wonders whether the manuals could be browsed the same way.

SEP-2640, the MCP Skills Extension (Final, created 2026-04-23), answers no to the first idea and yes to the second. Once a server declares the `directoryRead` setting, it MUST support `resources/directory/read` for every directory within the skill namespaces it serves as individual files, so Lena cannot pick favorites among those folders.

The method is not skill-specific, though. A server MAY support it on any directory resource it serves (a resource with `mimeType` `inode/directory`), under any URI scheme. Her manuals can become browsable through the same method without using `skill://`, and that part is optional.